**A single labeled string as the tool result**

A developer reading the tool output in the Claude Cookbook's Wolfram Alpha recipe from April 3, 2024 sees one block of plain text with headings inside it. The population example opened like this:

```text
Query:
"What are the 5 largest countries in the world by population?"

Input interpretation:
5 largest countries | by population
in all countries, dependencies, and territories

Result:
1 | India | 1.43 billion people |
```

More topic sections, such as `Names:` and `Demographics:`, came after the result. This layout comes from the Wolfram Alpha LLM API, which the recipe's Python code exposes to Claude as a tool named `wolfram_alpha`.